**Cutover and the chosen percentile**

Cutover is the point where a Claude API workload moves to the result picked by a measured latency search, an eval-based comparison of many latency changes. One check follows it: the production timing logs are read at the percentile that the search chose to measure. This is the same percentile at which the hand-over reported each result's seconds.